**Q: Can an organization with HIPAA readiness turned on issue ZDR enrollment links?**

A: No. The organization that creates user profiles and enrollment links, so that end customers can apply to Anthropic for zero data retention (ZDR), must be without HIPAA readiness. Two more conditions apply to it: it must be on the Claude API, and it must be set to **Customer use** in the Verification Portal. In most cases this is the same organization that serves your end customers. If none of your organizations meets all three conditions, ask your Anthropic account team.